A front-end developer wants her debugging agent to see a page's console output. She wrote the method in her driver, yet the model is never offered it.

In the browser toolset (`browser_toolset_20260801`), a beta helper in the Anthropic TypeScript SDK, four member tools stay off unless switched on: `file_upload`, `read_console`, `read_network` and `javascript_exec`. The switch is the `configs` option, shaped `{ <member>: { enabled: boolean } }`, which turns any member on or off:

```ts
const browser = new MyBrowser(backend, {
  configs: { read_console: { enabled: true }, read_network: { enabled: true } },
});
```

`MyBrowser` is her subclass of `BetaAbstractBrowserToolset20260801`. If she later wants the agent to run scripts or upload files, `configs` alone is not enough. `javascript_exec` and `file_upload` cannot be enabled without a `confirm`, the callback that approves or refuses each call.